A veterinary clinic's intake bot once typed a pet's name into the wrong field. The click meant to focus the name box had failed, and the code swallowed the error and carried on with the next step.

Claude's computer use tool (`computer_toolset_20260801` on the Claude API) can return several actions in one response, called a batch action, and later actions in a batch usually rely on earlier ones. A `type` call sends its text to whatever the preceding click focused, so running it after a failed click puts the words elsewhere.

Two rules follow for the executor. It runs the `tool_use` blocks sequentially, in the order they appear in `content`, and it stops executing at the first failure. The remaining blocks are not run, although each still needs a `tool_result` so that Claude learns it was skipped.